ID prefixes show which federation input a value belongs to when Claude Code runs in GitHub Actions. A value beginning `fdrl_` is a federation rule ID for `anthropic_federation_rule_id`, which needs `id-token: write`. One beginning `svac_` goes in `anthropic_service_account_id` and identifies the account the federated token acts as, while `wrkspc_` marks a workspace ID for `anthropic_workspace_id`. The Anthropic organization UUID belongs in `anthropic_organization_id`, and the audience for the GitHub OIDC token request in `anthropic_oidc_audience`. All of these workload identity federation inputs of the Claude Code Base Action are empty strings by default.